Editing an agent without overwriting a change made since it was read calls for a conditional update in the Claude Managed Agents beta. The caller sends back the version number it last saw (1 or higher) in the `version` field, as interactive callers are advised to do by default. If the agent has moved on, the API answers 409, and identical field values don't avoid that. Read the agent again, then resend. In Python:

```python
client.beta.agents.update(
    agent.id,
    version=agent.version,
    system="You are a helpful coding agent. Always write tests.",
)
```